**Q: Nobody in our practice group codes, so building our own Claude skill is off the table, correct?**

It is still possible. A skill is a reusable workflow that teaches Claude to complete a task in a repeatable way, and simple skills are written in Markdown with no code. More advanced ones can include executable scripts. Either way, skills are uploaded in Claude.ai settings, Claude Code, or the API.

Anthropic's guide for the legal industry notes that firms can build their own skills, and that some already exist: Anthropic has pre-built skills for PDF, Word, Excel and PowerPoint creation.